A developer at a regional publishing house has been asked to package the editors' house process so that Claude can follow it each time. She knows what the process is, but not which route to take to build it or how broad to make it.

Custom Agent Skills, which encode an organization's own workflows and expertise for Claude, can be created in three ways: with the Skill Creator, through the API, or in Claude Code. Anthropic's on-demand webinar "Agent Skills: Transform Claude from Assistant to Specialized Agent," presented by Marius Buleandra of the Applied AI team, offers hands-on guidance for creating Skills with these tools. It also gives best practices on three design questions: scope, examples and composition. The scope guidance is the part that speaks to her question about breadth.